Baggage allowances appear in four different places in the reference material of a Claude-powered airline FAQ bot, and the bot still misses them in eval cases. The developer's workaround so far has been to paste the allowances into yet another spot, and a fifth copy is half written.

The Claude API hill-climbing workflow (`/claude-api hillclimb`) classes this as a structural failure: the content is present in the artifact being tuned, but the model is not reaching it. The fix for that bucket is to reorganize instead of adding more of the unreached content. The workflow names three moves: consolidate duplicated facts into one table, split a monolith file, and fix the routing. For the FAQ bot, the developer drops the fifth copy, merges the four existing ones into a single allowance table, and corrects the routing so that baggage questions lead to it.